**Q: Some devices run a Claude Desktop build older than 20.24353.0. Users there had already connected to our managed MCP server, and "Auto-connect with your identity provider" didn't change their account. How do they switch?**

On those versions, a user who signed in to the server with a click keeps that sign-in while it lasts; the automatic move needs 20.24353.0 or later. To change to the identity provider's sign-in, the user opens the server's page, clicks **Disconnect**, and then clicks **Connect**. Claude Desktop asks your identity provider first and opens the browser only if that sign-in doesn't work. The device still needs at least 20.10192.0, since older versions ignore the `oauth.enterpriseManaged` key.